**In a HIPAA-enabled organization, is it harmless to leave the titles beta header on requests as long as `display` isn't `"titles"`?**

No. The header alone triggers the failure. Thinking titles, the beta Messages API feature that streams short status lines while Claude thinks, are not HIPAA eligible. When an organization is HIPAA-enabled, every request from it that sends `thinking-display-titles-2026-12-01` returns a 400 error, whatever display value the request uses.

The fix has two parts: take the header off, and set `thinking.display` to something other than `"titles"`. In the Python SDK, that means removing the string from the `betas` list, including in any shared helper that adds it by default. Both changes are needed, since `"titles"` sent without the beta header also returns a 400 error.